**Q: I run a small operations team at an investment fund. Why would my area be a good fit for AI agents in the first place?**

Anthropic's guide "The AI Investment Firm" gives three reasons in its chapter on middle-office operations. The work is high-volume, it is rule-bound, and operations teams already measure it. In the arrangement the guide describes, agents investigate breaks, the mismatches that appear when positions, trades or cash fail to match, and they watch the team's shared inboxes. Your operations team stays in charge and directs what the agents do. The guide frames this as a division of labor between people and agents.